**Q: We're sketching entity classes for a new XAF project on EF Core. My understanding is that the Dx Xaf plugin's modeling skill works for EF Core as well as XPO. True?**

True. The skill is devexpress-xaf-business-model, part of the Dx Xaf plugin for DevExpress XAF (eXpressApp Framework) in the Claude marketplace, and it designs XAF business model classes with either EF Core or XPO. According to its description, you use it when creating persistent classes, when defining relationships between entities, and when applying data annotations. Three kinds of relationship are named there: one-to-many, many-to-many, and aggregated. Creating, reading, updating, or deleting the objects themselves falls under a different skill in the plugin, devexpress-xaf-business-logic.